**If I change the bucket for one region through the Claude API's Google data controls update, I have to resend every other region or they get wiped, right?**

No. The beta Update Google-Managed Project Data Controls endpoint leaves alone whatever you omit: controls and regions that are left out of the request stay as they are.

```
POST /v1/organizations/providers/google/projects/{project_number}/data_controls
```

This call can turn a control on or off, or change the key or bucket set for a region. A request that names a new bucket for a single region therefore changes that region's bucket, while the other regions, and any control you did not mention, keep their current settings.